"With Claude, I rarely need to explain anything. It just works." The speaker also named four kinds of work in which Claude felt smarter to him: researching, thinking, making decisions, and understanding the world. These remarks, quoted in an Anthropic customer case study, come from David Boyle, who founded Audience Strategies, a company that chose Claude after evaluating multiple AI models.